The file `partials/rules/report-only-systems.md` is part of Claude for Financial Advisors, an Anthropic plugin kept in the GitHub repository anthropics/claude-for-financial-advisors. Headed "Portfolio systems that run reports", it sets rules for one kind of portfolio system: one whose tools identify households and accounts, look up a current value and run reports, but return no structured holdings. Its rules cover which calls need the advisor's confirmation, how a report's period is set, how report links are handled and where holdings come from.